# Adoption Memo: Adding Refusal Handling to Our Claude Fast Mode Traffic

**Proposal.** When a Claude model refuses a fast mode request (`speed: "fast"`), our gateway will resend it to another model with retry code of our own.

**Model coverage.** Fallback with fast mode lists these as supported: `claude-haiku-5-5`; `claude-sonnet-5-5` and `claude-sonnet-5-6`; `claude-opus-5`, `claude-opus-5-5` and `claude-opus-5-6`; `claude-mythos-5`, `claude-mythos-5-1` and `claude-mythos-5-2`; and `claude-fable-5`, `claude-fable-5-1` and `claude-fable-5-2`.

**Platform coverage.** The status is stable on Microsoft Foundry, on Claude Models on Google Cloud in both its Anthropic managed and Google managed forms, on Claude Platform on AWS, on Amazon Bedrock, on Amazon Bedrock (bedrock-runtime), and on the Claude API.

**Retry rules.** By default the gateway deletes `speed`, so the second model runs at standard speed. It keeps `speed` only for fallback models on which we have fast mode, together with any beta that fast mode needs. When a credit token is involved, it never adds `speed` to a request that lacked it. Adding the field makes a credit token invalid, whereas deleting it does no harm to the token.

**Reporting.** The gateway logs `usage.speed` from each response to learn which speed ran. One limit applies to streams in which a fallback model takes over later: the field retains whatever the first event reported, and the later model's speed appears in no field. Reports must not treat that streamed value as the fallback's speed.